Subagents in a Claude Cowork plugin are purpose-built assistants for specific kinds of work. Each subagent runs in its own context window and has a custom system prompt, specific tool access, and independent permissions. They are one of three components that a plugin, an installable package built around a job, can include, alongside skills and connectors.